**Choosing a Claude Code hook for the end of a turn**

A turn in Claude Code can end in three ways, and each has its own hook event (a point at which your configured handler runs automatically). If an API error cuts the turn short, the event to use is `StopFailure`. If the turn is interrupted, for example by pressing `Esc`, the event is `Interrupt`, which requires Claude Code v2.1.335 or later. When the main agent simply finishes its response, the event that fires is `Stop`. A handler attached only to `Stop` won't see interrupts or API errors.